**Q: Quick check: I can write an inline outcome rubric in markdown on an Anthropic Terraform deployment, and there's a length limit, right?**

Right on both counts. In the `anthropic_beta_deployment` resource, `initial_events.user_define_outcome.rubric.text.content` accepts plain text or markdown, and the grader treats either one as freeform text. The maximum length is 262144 characters.

```terraform
rubric = {
  text = { content = "- Lists every order\n- Saved as report.md" }
}
```

The rubric tells the grader how to assess the outcome that a `user_define_outcome` event asks the agent to produce. Besides this inline `text` form, a rubric can also be supplied as a file reference, using a `file` object with the rubric file's `file_id`.